**Runbook entry for "403 from sandbox code": one fix or two?**

I'm documenting on-call steps for our Claude Managed Agents setup, which uses `limited` cloud sandboxes. Draft says "403: check allowed hosts." Enough?

**Answer:** Split it in two, and have on-call read the message first. Managed Agents (beta) has two unrelated sources of 403 here:

- **The error names a blocked host.** Review which hosts the environment allows.
- **The error is a Claude API sandbox-restriction message**, such as `Access restricted by network policy. Contact IT Administrator.` or one starting `The organization that sent this request is not allowed from this sandbox.` The call has to be moved out of the sandbox. Adding hostnames to `allowed_hosts` doesn't resolve it, and switching to `unrestricted` networking is not a safe workaround.